**Skills get copied over as they are during conversion, right? No edits?**

Right. When the `/review-commerce-agent` command of the commerce-builder Claude Code plugin converts an existing shopping or merchant agent onto the anthropics/commerce-agents reference, its instruction is "Skills are copied unchanged." Code modules get different handling in the same step: on Python a row's module is imported from the reference package and the agent's own is retired, and in another language it is ported under the same name. Skills, which the reference uses to hold an agent's procedures, go in without modification.